**My `claude-opus-4-6` calls with `speed: "fast"` succeed, so fast mode is still working, right? They do seem slower.**

Success doesn't prove it. Anthropic removed fast mode for Claude Opus 4.6 on June 29, 2026, and the removal is silent. A request to `claude-opus-4-6` with `speed: "fast"` returns no error, but it runs at standard speed. Billing follows suit: you pay standard rates, not the premium pricing. To confirm what a given request received, read `usage.speed` in the response, which reports the speed used. If you want to keep fast mode, migrate to Claude Opus 4.8.